**`allow_on_chats_and_sessions` and other 2.21.0 additions (Ruby SDK)**

`allow_on_chats_and_sessions` was added to Project tag keys in version 2.21.0 of the Anthropic Ruby SDK, released on 2026-12-14. That version also changed the client's OpenTelemetry spans, which gained the refusal category, and it began reporting automatic approvals of spend-limit increases through the API.